**Comparison: three writing skills in Business Context Skills - Automations.app**

Several skills in Business Context Skills - Automations.app, a plugin in the Claude marketplace, produce written business context. This table compares three of them using the descriptions in the plugin's listing.

| Skill | What it produces | What goes into it | Stated qualities or limits |
|---|---|---|---|
| `business-context-intake` | Context records made from business notes | Facts, evidence, scope, owner and effective dates | The records are clear and reusable |
| `business-context-agent-brief` | A business context brief for an AI assistant | Authorized facts, metric definitions and assumptions | The brief is concise and scoped |
| `business-context-audience-segments` | Draft definitions and rules for analysis | Business audience definitions and segment inclusion rules | No profiling of individuals and no exposure of personal information |

The starting material differs from skill to skill. For `business-context-intake` it is a set of business notes, which the skill converts into records that state their facts, evidence, scope, owner and effective dates. For `business-context-agent-brief` the facts must be authorized ones, and they are used together with metric definitions and assumptions.

Purpose separates them as well. Intake records are written to be reused. An agent brief has a specific reader, an AI assistant, and is kept short and limited in scope. The output of `business-context-audience-segments` serves analysis: it defines business audiences and sets the rules for inclusion in a segment, while neither profiling individuals nor exposing personal information.